Checking a draft for accuracy, a research editor wants to click straight through to the filing behind a revenue figure. Anthropic's initiating-coverage skill, in the equity-research plugin of the anthropics/financial-services repository, plans for that at the back of the report. Its Task 5 (Report Assembly) reference reserves pages 41-50 for three appendices: data sources and references, detailed financial model assumptions, and additional supporting tables. The tables cover extended financial projections, detailed comparable companies data and sensitivity analyses. Sources are listed with dates and grouped into five categories: SEC filings with EDGAR links, earnings calls with transcript links, company materials, industry reports and news articles. The reference states the link rule in bold: "ALL URLs must be clickable hyperlinks". The editor would find the filing in the SEC group and follow its EDGAR link.